The "Contact Center iOS 5-Minute Preflight Runbook" is a checklist in the partner-built Zoom plugin, a Claude plugin for planning, building and debugging Zoom integrations that lives in Anthropic's GitHub repository anthropics/knowledge-work-plugins. Inside the plugin its path is `skills/contact-center/ios/RUNBOOK.md`. Its opening instruction reads "Use this before deep debugging," referring to Zoom Contact Center integrations on iOS. The runbook describes itself as a recommended operational convention and not a required skill file, and it names `SKILL.md` as the skill's entrypoint.